**What bare mode still reads from settings**

Bare mode, which Claude Code enters with the `--bare` flag, does not ignore settings files. It continues to read them, and that includes their permission rules. What changes is execution of discovered extensions: a hook defined in `~/.claude/settings.json` won't run, and neither will an MCP server declared in the project's `.mcp.json`.